# Timeline: how the Claude directory of connectors grew

Connectors give Claude access to outside apps on a user's behalf, and Anthropic lists them in the Claude directory. Two dates mark the directory's development up to spring 2026.

**July 2025: launch.** The Claude directory launched.

**July 2025 to April 2026: growth and usage patterns.** Over this period the directory grew to over 200 connectors, according to Anthropic's announcement of April 23, 2026. They spanned popular apps for design, finance, productivity and health. Anthropic also reported a pattern in how people used them: they often connected multiple apps and put them to work together in a single conversation with Claude. To illustrate, Anthropic described a product manager who pulls a query from Amplitude, turns it into a Canva deck and drops the link into Asana for the team, all without leaving the conversation.

**April 23, 2026: expansion beyond work.** Anthropic announced new connectors in the Claude apps for everyday life. The company presented the release as extending the same functionality to more of the tools people use outside of work. AllTrails, Instacart, Audible, Tripadvisor and Intuit TurboTax were among the apps it named, and they joined the work tools that people could already connect.